Joining a Team or Enterprise organization affects an existing Claude profile only if you choose to use that organization alone. In that case the artifacts on your profile come off it, their public links stop working, and you can't add them back. Your username and profile stay with you. If you keep both accounts, nothing changes. Claude profiles and usernames are in beta on Ultra plans.